An identifier such as `uprof_011CZkZCu8hGbp5mYRQgUmz9` is the `id` of a Claude API user profile, a record that stands for one of a platform's end customers. Anthropic's example ID shows the prefix `uprof_`. The value arrives inside an object marked `"type": "user_profile"`, delivered with status 200 when registration succeeds. The call that produces this response is the beta Create User Profile endpoint, reached at `POST /v1/user_profiles`.